**How far does the damage from one history edit spread, and how long does it last?**

On a preserved-thinking model such as Claude Mythos 5.2, it spreads forward from the edit point. Each `thinking` block's `signature` covers every message before it, so altering one earlier turn invalidates all the thinking blocks that follow that turn. It also repeats. Whenever a later request replays one of those stale blocks, the Claude API runs the check again and the block fails again. Suppose you change turn 3 once and the conversation continues for 20 more requests that replay the stale blocks: a per-request count keeps climbing even though there was one edit. That is why such a count overstates the damage.